AWS Support is the channel for customer support inquiries about Claude in Amazon Bedrock. A customer who runs Claude through Amazon Bedrock and has a support question contacts AWS Support, or alternatively reaches out to their AWS account manager. Both of these contacts sit on the AWS side, so a support inquiry about Claude in Bedrock begins with AWS through either route.